**A plugin loads without its hooks**

If `hooks/hooks.json` in a Claude Code plugin contains malformed JSON, sessions load the plugin while skipping every hook in that file, and this continues until the JSON is repaired. Running `claude plugin validate` on the plugin exposes the cause: it prints `Invalid JSON syntax: <parse error>`. The same message is printed when the manifest itself isn't valid JSON, so check both files when you see it.